**Q: I assumed `repo=acme/payments` in a Claude Code link would search my disk for that repository. I have it cloned, yet the session started in my home folder. Bug?**

That is the expected behavior. In a `claude-cli://` deep link, the `repo` parameter resolves only to clones that Claude Code has already seen. When it hasn't seen yours, the session opens in your home directory.

You have two fixes. The first is to run `claude` once inside the clone so that Claude Code records its path. After that, this link lands in the repository:

```text
claude-cli://open?repo=acme/payments&q=review%20open%20PRs
```

The second is to change the link to use the `cwd` parameter in place of `repo`, with an absolute path to the directory as its value.